**Troubleshooting: context editing is enabled but the cost has not moved**

*Symptom.* A Python agent on the Claude API sends context-editing edits, and its cost looks the same as before. The Claude Cookbook notebook "Cost Optimization on the Claude API" (August 9, 2026) shows this case. Its claims agent, on the notebook's Sonnet model at medium effort with caching, cost $500 and $494 per 10k tasks without the edits, and its first trial with them cost $500 and still passed 10/10.

*Check the request first.* Context editing goes through the beta client and takes both a beta flag and a list of edits. Confirm that the `client.beta.messages.create` call carries these two arguments:

```python
betas=["context-management-2025-06-27"],
context_management={"edits": [
    {"type": "clear_thinking_20251015"},
    {"type": "clear_tool_uses_20250919"},
]},
```

If the arguments match, the edits may be configured correctly and simply have nothing to do.

*Cause 1: the loop is too short for tool clearing.* The `clear_tool_uses_20250919` edit fires at a trigger that defaults to 100K tokens. The notebook's loop peaks at roughly 15K, so the trigger is never reached and every request goes out unchanged. Compare the peak context size of your own loop with that default.

*Cause 2: the thinking edit is on its defaults.* On the Sonnet model that the notebook uses, `clear_thinking_20251015` keeps all prior thinking by default. Listing it with only a `type` field, as above, therefore removes nothing. The notebook states this default for that model alone, so it should not be assumed for a different one.

When both causes apply, neither edit alters a request, and an unchanged bill is the expected outcome rather than a sign of a bug.